**If so much runs on COBOL, why is it so hard to find people who understand it?**

Anthropic's article on COBOL modernization says the number of people who understand COBOL shrinks every year, and it gives three reasons. The developers who built these systems retired years ago, and their institutional knowledge left with them. Production code has been modified repeatedly over decades while the documentation failed to keep up. And few replacements are being trained, because COBOL is taught at only a handful of universities. Anthropic adds that finding engineers who can read the language gets harder every quarter.